A regional newspaper plans live election-night summaries and expects far more Claude traffic than on an ordinary evening. Its developer starts drafting a message to Anthropic asking for a higher ceiling, then checks which offering the newsroom tool uses: Claude Models on Google Cloud (Google managed).

That changes the recipient. For this offering, Google Cloud manages both rate limits and quotas, so a request for more headroom goes through Google Cloud. The place to look is Google Cloud's page titled "Quotas for Anthropic Claude models," at `https://docs.cloud.google.com/gemini-enterprise-agent-platform/models/partner-models/claude/quotas`. It gives the details of the limits and explains how to request a quota increase.